Base44 is a plugin listed in the Claude plugin marketplace on claude.com. Its listing describes it in one line: "Build and deploy Base44 full-stack apps with CLI project management and JavaScript/TypeScript SDK development skills". The plugin therefore covers two kinds of work on Base44 apps: managing a project through the command-line interface (CLI), and developing in JavaScript or TypeScript against the software development kit (SDK).